**Q: Someone told me the Anthropic employee who built those internal sales tools with Claude Code wasn't an engineer at all. Is that true?**

Yes, that is true. The person is Jared Sires, the subject of Anthropic's article "How one Anthropic seller rebuilt his team's workflows with Claude Code," dated June 5, 2026. Before joining Anthropic in 2024, Sires had never written a line of code and had never opened a terminal. His background was in sales: he was a startup account executive. By the time the article appeared, he was a go-to-market (GTM) product manager, and Anthropic's Sales team was using tools that he had built with Claude Code.